`HTTP 403 Forbidden` appears in the logs on a brand-new Linux host at a commercial print shop. The firewall lets traffic out and the developer has rechecked her token, but Claude still can't reach the job-queue tools. Her company limits Claude access to approved network addresses, and nobody had registered this host.

That restriction is the Claude IP allowlist, and in Claude Enterprise it applies to MCP tunnel connect tokens and setup tokens. When the address that traffic leaves from, the egress address, is missing, setup fails with 403 or the tunnel client logs `HTTP 403 Forbidden`. The fix belongs to someone with the Owner or Primary Owner role, who adds the egress address of each cluster, host, or forward proxy to the allowlist. She should send that person the new host's egress address.